An IT consultant is studying how Claude customizes Cowork plugins before recommending it to a client. She wants to see the search patterns it uses, how it finds connectors, and what a finished connection file looks like.

The cowork-plugin-customizer skill in Anthropic's knowledge-work-plugins repository lists three additional resources:

- `references/mcp-servers.md` holds the MCP discovery workflow, the category-to-keywords mapping and config file locations. Claude draws on its keywords when searching the MCP registry.
- `references/search-strategies.md` holds knowledge MCP query patterns for finding tool names and org values, used when gathering context from chat, documents and email.
- `examples/customized-mcp.json` is an example of a fully configured `.mcp.json`, the plugin's MCP config file.

Her three questions map to `search-strategies.md`, `mcp-servers.md` and the example file, in that order.